**Q: I just came across the hookify plugin. What does typing `/hookify` actually do?**

`/hookify` is the main command of the hookify plugin, which lives in Anthropic's GitHub repository anthropics/claude-plugins-official. It creates hook rules that prevent unwanted behaviors in Claude Code. The behaviors can come from two places: an analysis of the current conversation, or explicit instructions that you give it.

The command takes one optional argument, a description of a specific behavior to address:

```
/hookify Don't use console.log in TypeScript files
```

That form builds a rule from your instruction. Typing `/hookify` alone starts from the conversation instead and looks for behaviors you have corrected or been frustrated by.